**`remaining` is resent, not set once**

`remaining`, the field of `task_budget` that carries leftover budget past a client-side compaction, has to accompany each later request in the loop. Compaction here means your code summarizing or rewriting the message history. The request that performs it is only the first to include the value. Because `remaining` defaults to `total` when omitted, keep it in `output_config` from then on. Task budgets are advisory and in beta on the Claude API, enabled with `task-budgets-2026-03-13`.